A picture that goes to an LLM or comes from one travels as base64 text in the Model Context Protocol (MCP), schema version 2026-07-28. The object sets `type` to `"image"`, holds the encoded bytes in `data` and gives the format in `mimeType`, which makes it an `ImageContent` block. Only `annotations` and `_meta` can be omitted. This PNG is annotated for the user with priority 0.9:

```json
{
  "type": "image",
  "data": "iVBORw0KGgoAAAANSUhEUgAAAAEAAAABCAYAAAAfFcSJAAAADUlEQVR42mNk+M9QDwADhgGAWjR9awAAAABJRU5ErkJggg==",
  "mimeType": "image/png",
  "annotations": {
    "audience": ["user"],
    "priority": 0.9
  }
}
```